**Q: I tweaked a workflow I saved earlier and want to try the new version without leaving my Claude Code session. What's the proper routine for editing one?**

A saved dynamic workflow is a `.js` file that runs as `/<name>`. You can change it by editing that file directly or by asking Claude to make the change. Follow this order:

1. Before you edit or ask, run the bundled `/workflow-authoring` skill. It loads the script-writing reference that Claude works from, and it requires Claude Code v2.1.248 or later.
2. Make the change.
3. Run `/reload-skills`, which re-reads the workflow directories.
4. Run `/<name>` again.

The reload in step 3 is what lets the current session run your edited version.